"Done" is defined before implementation begins when Anthropic's Code Modernization plugin rewrites a module. The definition is a set of characterization tests, each pairing a concrete input with the output expected from the legacy logic and citing its `RULE-NNN` id(s) from `BUSINESS_RULES.md` in a one-line comment or the test name, so the trace can find it. They go in `modernized/$system/$module/src/test/`, substitute fake values of the same shape for legacy credentials, and take live values from environment variables. Work continues only after the user says yes. The test-engineer subagent writes them in Step 1 of `modernize-transform`.